**Is there some kind of linter for Claude Code plugins that I can drop into our CI pipeline? I'd also like it to check our skills and agents.**

There is, and it's called `claude plugin validate`:

```bash
claude plugin validate <path> [options]
```

It validates a plugin manifest, a marketplace manifest, or the skills, agents, and commands in a directory. The `<path>` argument is either a manifest file or a directory.

The command exits with a code that a CI job can act on. Exit `0` means validation passed, possibly with warnings. Exit `1` means validation failed, and exit `2` means the validator hit an unexpected error. Because it runs from a shell or script outside a Claude Code session, a pipeline step can call it directly.